A baseline grading spot-check, run before round 1 of `/claude-api hillclimb` on a Claude-powered app, takes a handful of the lowest-scoring cases and lays three items side by side for each. They are the model's actual output, the reasoning of the judge that graded it, and the expected value. Reading the three together answers two questions: did the judge grade fairly, and is the ground truth correct?